**App permissions setting for artifact apps**

App permissions is one of the beta organization settings for Claude artifacts installed as apps, located in Organization settings > Artifacts on Team and Enterprise plans. When it's on, an installed app can ask for notifications, keyboard shortcuts, a menu bar or system tray item, and floating over other windows. It requires the Install as app setting. Team plans have App permissions on by default, and Enterprise plans have it off by default.